`/schedule` creates a recurring task in Claude Cowork when typed in the prompt. Opening Scheduled in the Cowork sidebar is the other way to set one up. This example runs the `/pipeline-review` skill from the Sales plugin each week:

```
/schedule Every Monday at 8am, run /pipeline-review against the current Salesforce pipeline and write the scored sheet and review doc to a new folder under Pipeline named for the week.
```

The skill then scores the pipeline and writes the doc every Monday morning.